**Smallest possible `source` for a web-hosted image in a Claude request?**

Two fields do it: `type` set to `url`, and a `url` field holding the address.

```python
{
    "type": "image",
    "source": {
        "type": "url",
        "url": "https://platform.claude.com/docs/images/vision-example.jpg",
    },
}
```

Place that block in the `content` list of a user message in the Claude Messages API. Anthropic's Python vision example shows the contrast with the `base64` source type clearly. Its `base64` request first downloads the picture and encodes it, then sends `media_type` and `data`. Its `url` request hands over the address unchanged and performs neither step. The supported media types for images are `image/jpeg`, `image/png`, `image/gif` and `image/webp`.